**Support reply: "Our Sonnet agent got worse after we added the advisor reminder"**

Your setup uses the advisor tool, a beta feature of the Claude Messages API (header `advisor-tool-2026-03-01`). The executor model does the work and can consult a stronger advisor model mid-generation. You added a nudge, a user message reminding the executor to call the advisor, before its second assistant turn. Your logs show that without the nudge your Sonnet executor usually made its first call around turn 8.

That points to timing. A turn-2 reminder can prompt a consult before the executor has read the problem or collected any context, and that early call can take the place of a later, better-informed one. Anthropic's tests show how quickly executors react: after a nudge at turn 2, 74 percent of Sonnet attempts and 98 percent of Claude Haiku 4.5 attempts called the advisor at once. Where a workload's first call normally came at turn 7 or later, the nudge correlated with task performance falling 3 to 4 percentage points.

An early nudge is not always harmful. On a browse workload where the executor already consulted the advisor 86 percent of the time, the turn-2 reminder raised advisor use and task performance did not suffer. Across Sonnet executors (a result reported for the family, without a version), pass rates showed no measurable change.

Two options suit your case:

1. Remove the nudge. Anthropic measured no pass-rate gain from it on Sonnet executors.
2. Keep it but move it later. `NUDGE_TURN` is the assistant turn before which the reminder is inserted. When an executor already calls reliably, typically starting at turn N, `NUDGE_TURN` should be greater than N. With your baseline near turn 8, that means 9 or more.

Before nudging any other workload, record its un-nudged first-call turn.